**Lookup table: from executor condition to error text**

When your application handles calls from the Claude API's browser use tool (`browser_toolset_20260801`) itself, it decides what Claude is told about each failure. A supported model such as `claude-fable-5-2` reads the text of an `is_error: true` result and adjusts its approach, so the sentence matters. This table pairs common conditions with wording that works.

| Condition in the executor | Text to return |
| --- | --- |
| A page didn't load in time | `Error: Navigation to https://example.com/status timed out after 30 seconds. The page may be unavailable.` |
| The URL uses a scheme you refuse | `Error: Navigation refused. Only http and https URLs are allowed.` |
| An element reference is stale or unknown | `Error: ref_3 is stale or not found on the current page. Re-read the page to get fresh references.` |
| The member tool is disabled or not implemented | `Error: javascript_exec is not enabled in this environment.` |
| The call was skipped because a previous call in the turn failed | `Not executed: an earlier action in this turn failed.` |

Most rows name the thing involved: the URL, the reference, the member. Some add the rule that was broken, as the scheme refusal does by listing what is allowed. The stale-reference row goes further and prescribes the recovery. An element reference is a handle like `ref_3` that identifies an element on the page, and rereading the page yields fresh ones.

Compare the first row with `Error: navigation failed`. That version omits the address, the duration and any cause, and leaves the model without a basis for its next move.